**Someone told me the Brex integration for Claude can only look up users by ID. True?**

No. A lookup by ID is one of four user tools that the Brex integration for Claude lists. The full set is get_user_by_id, get_user_myself, list_users and list_users_by_name_or_email. As its name shows, list_users_by_name_or_email works from a name or an email rather than an ID. These four user lookup tools are part of the ten tools on the Brex listing in the Claude marketplace; the other six concern cards, expenses, limits, expense policy and reimbursement payout dates.